Gabriel administers Claude Code at his company and is about to clear leftovers from a workstation. He remembers an unsent bug report, and a coworker is missing a synced skill that Claude Code removed. He needs to know which folders to spare.

Four paths under `~/.claude/` matter here:

- `~/.claude/feedback-bundles/` holds feedback and bug-report archives. Deleting it loses the ones not yet sent to his Anthropic account team.
- `~/.claude/feedback/drafts/` holds Claude-drafted feedback, and deleting it loses any drafts that haven't been sent.
- `~/.claude/skills/.trash/` and `~/.claude/plugins/.trash/` are the chance to recover synced skills and synced plugins that Claude Code removed. Deleting them ends that chance.

Gabriel should send the bug report and recover the skill from the machine that lost it before he deletes these folders.